**Continuing a paused batch request with its resumption token**

*Okay, my Claude Message Batch gave me a resumption token for a paused request. Do I just post the token by itself? And can I stream the rest so I can watch it finish?*

Put the token in a request in a new batch, created with the Resumable Messages beta header `resumption-2026-10-08`. Don't stream it, because batches don't support streaming. The token takes this shape:

```json
"resumption": { "type": "enabled", "token": "Er0BCkYIBxgC..." }
```

The token alone isn't enough, since Claude needs its earlier output. End the request with a single `assistant` message containing the `content` blocks from every response in the turn, not only the latest. If no block has completed yet, add no message. When the new batch ends, check for another pause and resend, repeating until the turn ends.